How many sign-outs can a Claude Enterprise organization send before it is throttled? No limit exists specifically for signing members out. The calls fall under the rate limit shared by the Admin API endpoints. Once the organization exceeds it, the beta endpoint `POST /v1/organizations/users/{user_id}/sign_out` responds with 429, and the timing for the next attempt comes from the `retry-after` header.